To decide whether another page of results exists, an MCP tool can add the number of items it is returning to the offset it started from and compare the sum with the total. If the total is larger, more results remain and the sum is where the next page begins; otherwise the page omits that field. Anthropic's mcp-builder skill implements this in its SDK v2 guide for Node/TypeScript servers with the variables `nextOffset` and `hasMore`:

```typescript
const nextOffset = offset + users.length;
const hasMore = data.total > nextOffset;
const page = {
  total: data.total,
  count: users.length,
  offset,
  users,
  has_more: hasMore,
  ...(hasMore ? { next_offset: nextOffset } : {})
};
```